Greta heads people operations at a manufacturing plant and has one worry about letting employees put handbook questions to an AI: what happens when someone asks about a sabbatical rule that the company never wrote? She doesn't want an invented answer passed around the floor.

The policy-lookup skill in Anthropic's human-resources plugin sets three guardrails for Claude that bear on this. First, it must always cite the document and section that an answer comes from, which lets Greta check it. Second, the skill says: "If no policy is found, say so clearly rather than guessing". A question about a nonexistent sabbatical rule should therefore get a plain statement that nothing was found. Third, for legal or compliance questions, Claude is told to recommend consulting HR or legal directly.